# What the dcf-model Skill Builds, and Why Its Numbers Stay Live

Anthropic's `anthropics/financial-services` repository on GitHub includes, in its model-builder agent plugin, a skill named `dcf-model` and titled "DCF Model Builder". A Discounted Cash Flow (DCF) model values a company by projecting its cash flows and discounting them to the present. The skill produces such models for equity valuation, following investment banking standards. It retrieves financial data from SEC filings and analyst reports, builds cash flow projections with WACC (weighted average cost of capital) calculations, performs sensitivity analysis, and delivers an Excel model with an executive summary. The sensitivity analysis sits at the bottom of the DCF sheet.

The skill is meant for three kinds of request: valuing a company with DCF methodology, intrinsic value analysis, and detailed financial modeling with growth projections and terminal value calculations. For data, it defaults to everything the user provides together with the MCP servers that are available.

One rule is labeled non-negotiable: formulas over hardcodes. Projections, margins, discount factors, present values and sensitivity cells must all be live Excel formulas, never results computed in Python and written in as numbers. In openpyxl, the Python library used for standalone files, the difference looks like this:

```python
ws["D20"] = "=D19*(1+$B$8)"     # correct
ws["D20"] = calculated_revenue  # wrong
```

The reason is that the workbook has to flex when the user changes an assumption, and a pasted number does not.

Typed-in numbers are allowed in only three categories:

1. Raw historical inputs.
2. Assumption drivers, such as growth rates, WACC inputs and the terminal growth rate.
3. Current market data, such as share price and debt balance.

Like the other agents in the repository, this one drafts analyst work product for review by a qualified professional; the repository states that nothing in it is investment advice.